**Q: If I retry a Resumable Messages resume request after the stream breaks, is the retry free? I'd expect to get the same text back.**

It is billed, and the output is new. With Resumable Messages (beta, Claude Platform), the API charges for every retry of a resuming request that it serves. Each served retry generates new output, and server tools can run again as part of it, so account for both when you decide how often to retry.

This affects your UI as well. If a stream failed after you had shown some of its new output, remove that new output from your display, because the retry produces its own.